For most Zoom integrations that need event notifications, the better fit is the option with simpler setup, even though it has higher latency than a persistent WebSocket and requires a publicly reachable endpoint. Zoom sends each notification to that endpoint by HTTP POST. This mechanism is webhooks, and the assessment comes from the "Webhooks vs WebSockets" table in `zoom-general`, a skill in the partner-built Zoom plugin for Claude.